**The Admin API's role in attaching EFS storage**

The Admin API provides the way past one refusal in Enterprise Frontier Safeguards (EFS) on Claude Platform. While Anthropic Human Review is still on for a workspace, Anthropic refuses to attach a bucket or key to it. Through the Admin API, a platform offering EFS to its customers sends one request that sets both storage fields, which attaches the bucket and turns off Human Review together.